**Just one of my Claude Code subagents would benefit from a longer-lived cache. Can I set it for that subagent without changing the rest?**

Yes. Put a `cacheTtl` value in that subagent's `experimental` frontmatter field, and it sets the prompt cache time to live (TTL) for that subagent's requests. This needs Claude Code v2.1.248 or later.

Two things can stop it from applying. First, Claude Code ignores a `1h` there while your Claude subscription is using usage credits, the billed usage past your plan's limit. Second, it ranks below three other controls: `FORCE_PROMPT_CACHING_5M=1`, the `CLAUDE_CODE_SUBAGENT_PROMPT_CACHE_TTL` environment variable, and the `subagentPromptCacheTtl` setting. If any of those applies, the frontmatter value isn't used. It does outrank `ENABLE_PROMPT_CACHING_1H=1` and the default.